**Claude Code's `--agents` flag**

The `--agents` flag in Claude Code takes a JSON object. It accepts a file path as well, but only when `--print` (`-p`) is also passed. Breaking that rule produces the first error below, and the other two are related `--agents` errors:

```text
Error: --agents takes a JSON object, or a file path only with --print (-p)
Error: Invalid --agents configuration:
Error: --agents file not found
```